**`prefix_mismatch_behavior` across SDK languages**

`prefix_mismatch_behavior` is a thinking block binding setting in the Claude API whose name changes form by language. Java and PHP write it as `prefixMismatchBehavior`, with a lowercase first letter. C# and Go write it as `PrefixMismatchBehavior`, with an uppercase first letter. Set to `"drop_block"` and sent with the `thinking-binding-controls-2026-08-01` beta header, it has the API drop thinking blocks from turns kept after threshold compaction. On Claude Sonnet 5.5 and Claude Haiku 5.5, that works only with `thinking: {"type": "adaptive"}`.